A travel-planning chatbot has a home-made fix for long trips: a separate prompt asks for a recap, which is pasted above the last few messages. The developer would prefer something built in.

Keep-tail compaction on Claude's Messages API does this job: the API summarizes the older turns, and the recent ones follow the summary word for word. The feature is in beta, works on select models, and requires the beta header `compact-2026-09-04`. In the Python SDK on the Claude API, with Claude Opus 5.6 and `older` holding the messages to summarize:

```python
client = anthropic.Anthropic()

summary = client.beta.messages.create(
    model="claude-opus-5-6",
    max_tokens=16000,
    betas=["compact-2026-09-04"],
    messages=older,
    compaction={"type": "summarize"},
)
```

The follow-up request, which sends the returned block and then the kept turns, carries the same header.